**Telling add-in builds apart in Claude for M365 telemetry**

An observability engineer wants to know whether a batch of odd traces from Claude for Excel all came from one build of the add-in. She groups by version and finds that every record says `1.0.0`.

That value never changes. Claude for M365 (Claude for Excel, PowerPoint, Word, and Outlook) sets three resource attributes on every span and log record it sends to a custom OpenTelemetry collector:

- `service.name`: fixed value `office-agent`
- `service.version`: fixed value `1.0.0`
- `git.sha`: the build commit

She should group by `git.sha`, the attribute that identifies the build, and can filter on `service.name` to pick out the add-in's data. Custom collectors are available to Claude Enterprise organizations and to direct-provider deployments on Amazon Bedrock, Google Cloud Vertex AI, Microsoft Foundry, or an LLM gateway.